A developer is budgeting a research assistant for a travel agency. It checks flights, hotels and trains in one long run of lookups, and his spreadsheet counts Claude's reasoning only once, as output. He wants to know whether that estimate is complete.

It leaves something out. With interleaved thinking, Claude can reason again after every tool result, and each such round is charged in two ways. The round is billed first as output. It is then billed as input for the rest of the turn.

For the travel assistant, reasoning about the first flight result counts as output tokens when Claude produces it, and as input tokens through the hotel and train lookups that follow in that turn. His spreadsheet needs both lines for every round of thinking in a task with many tool calls.